# Design note: where a custom Claude for iOS widget keeps what you enter

Widgets that Claude makes in a chat for iPhone and iPad (beta on Pro, Max, and Ultra plans) can hold counts, streaks, lists, and similar entries. Those entries are saved on the device where you made them. They don't sync to another device, and the device's backups don't contain them. Local storage does not mean the values never leave: a widget can send them to a site you allowed, a connected app (a connector), or Claude.

The events that erase entries fall into four groups.

**Session and device**
- You sign out of Claude, or the session ends, for example when it expires or you use Log out of all devices.
- You delete the Claude app or move to a new device.
- You delete the widget or its artifact.

**Connections**
- You disconnect or turn off an app the widget uses.
- You disconnect or turn off an app that the widget's scheduled task uses, if Claude listed that app in the widget.
- You take back the widget's access to an app.

**Changes you ask Claude for**
- The change adds a site or more access.
- The change removes a connected app, your location, Claude, or content from a scheduled task or a chat.

**Switching account or organization**
The result depends on the widget. One that uses a connected app or your location, or that gets content from a scheduled task or a chat, loses its entries. Other widgets keep theirs until you switch back.